**Q: A couple of our engineers have added their own MCP servers to Claude Code's config on a shared server. We use `managedMcpServers` in Claude Desktop. What happens when they connect over SSH?**

Their servers won't load. In a Claude Desktop SSH remote session, `managedMcpServers` reaches the host as the Claude Code managed setting that keeps the session from loading MCP (Model Context Protocol) servers that users define in Claude Code's own configuration on the host. The servers that you manage take a different route: they are reached from the user's device, not from the host. One condition applies: if the host has its own Claude Code managed settings, those take precedence over the Claude Desktop policy.